The migration checklist in the Zoom plugin's zoom-apps-sdk skill lists eight steps for upgrading the Zoom Apps SDK version:

1. Update `@zoom/appssdk` in package.json.
2. Run `npm install`.
3. Check the changelog for breaking changes.
4. Test all capabilities in the Zoom client.
5. Verify that `getSupportedJsApis()` includes the app's APIs.
6. Test in both meeting and main client contexts.
7. Test that the browser preview fallback still works.
8. Update the `version` parameter in `config()` if needed.